# Token count, token price, and credits: three separate quantities

What a developer pays for Claude API traffic depends on how many tokens the text becomes, what each token costs, and any credits the account holds. Announcements on October 7, 2026 touched each quantity, and they applied to different models and plans.

**Price moved for one model and one token type.** A prompt cache read on Claude Sonnet 5.5 fell from $0.20 USD to $0.10 USD per million tokens, which is 0.05x the base input price instead of 0.1x. An application that reads 50 million cached tokens on Claude Sonnet 5.5 paid $10 for them before the change and $5 after it. Cache writes and all other prices were unchanged, so the total bill fell only by the saving on cache reads. The price of a cache read differs by model, and neither $0.10 nor 0.05x can be carried over to another model.

**Count moved for a different model.** Claude Haiku 5.5, launched the same day, uses a tokenizer that produces more tokens for the same text. A team migrating from Claude Haiku 4.5 therefore cannot reuse its old token totals as a forecast and has to count its prompts again on Claude Haiku 5.5.

**Credits came from subscriptions.** Claude Max, Ultra, and Team plans began to include monthly API credits, which subscribers claim.

A spreadsheet that models all three keeps one row per model for cache read price, one row per model for measured token counts, and a separate line for plan credits.